**Q: Our IT team connected the Claude add-in to Foundry through our Microsoft work accounts. Today a "Use your Microsoft account" button showed up above a connection form. Is something broken?**

Claude for Microsoft 365 shows that button when Microsoft sign-in is available but the add-in couldn't sign in or renew your token by itself. Microsoft sign-in is a setup for Foundry or a gateway in which the add-in connects with the work account that's signed in to Office. Select "Use your Microsoft account" first. If it doesn't connect you, or if the button isn't shown at all, enter the gateway token or Foundry API key from your admin and select "Continue". A token or key entered in the form doesn't renew.